**Q: Am I right that the receivables side of the BILL integration for Claude is just two tools, both about invoices?**

Yes. BILL's listing in the Claude marketplace shows exactly two tools with the `receivables_` prefix: `receivables_get_invoice` and `receivables_list_invoices`. As the names indicate, the first gets an invoice and the second lists invoices. They account for two of the integration's ten tools, alongside six payables tools and two spend tools. Because the BILL integration is read-only, these receivables tools let Claude look at invoices under the signed-in user's permissions without altering them.